**Q: We've used the computer use demo before. Isn't the browser-use-demo basically the same thing, so it could also operate a desktop app for us?**

No, its scope is narrower. The browser-use-demo in Anthropic's claude-quickstarts repository focuses exclusively on browser-based tasks, whereas computer use provides general desktop control for any application. The two demos do share many capabilities. What the browser demo adds is specific to the web: it is optimized for web automation with DOM-aware features, meaning features that work with the page's structure, such as element targeting, page reading and form manipulation. It also adds web-specific actions and can target elements by reference (`ref`) instead of only by coordinates. Operating a desktop application is a job for computer use.